**Q: My understanding is that Addepar's upcoming capital activity gives alts-brief a full call history, past and future. Is that so?**

No, that read is forward-looking only and does not return calls that already happened. When Addepar is connected, the alts-brief skill in Anthropic's Claude for Financial Advisors plugin uses upcoming capital activity for future-dated capital calls, listed by fund and date. Addepar returns them alongside the household's cash balances, so coverage is assessed against real cash rather than an estimate. These figures feed the flags in Step 4 of the skill. For recent calls, contributions and distributions, the skill turns to a separate Addepar item, private-fund cash movements.